**Q: Built `weather-all.jar` for my Kotlin MCP server. What goes in the Claude for Desktop config? I use a Mac and a Windows PC.**

Add the Model Context Protocol (MCP) server to `claude_desktop_config.json` with `java` as the command and `-jar` plus the absolute path of the shadow JAR as arguments. On macOS or Linux:

```json
{
  "mcpServers": {
    "weather": {
      "command": "java",
      "args": [
        "-jar",
        "/ABSOLUTE/PATH/TO/PARENT/FOLDER/weather/build/libs/weather-all.jar"
      ]
    }
  }
}
```

The Windows version differs in the path, which uses escaped (doubled) backslashes:

```json
{
  "mcpServers": {
    "weather": {
      "command": "java",
      "args": [
        "-jar",
        "C:\\PATH\\TO\\PARENT\\FOLDER\\weather\\build\\libs\\weather-all.jar"
      ]
    }
  }
}
```

Replace the placeholder folders with the real location of your `weather` project on each machine, then save and restart Claude for Desktop.